**The closing parts of a sample meeting-prep document in Claude for Financial Advisors**

Claude for Financial Advisors is Anthropic's plugin of ready-to-run workflows for Claude Cowork. Its `/pre-meeting` skill builds a client review prep document. The onboarding skill keeps a sample of that output in `skills/onboarding/references/miller-demo.md`, written for Jordan and Casey Miller. The Millers are a made-up household: every name, figure and date in the file is illustrative, and none of it came from a connected tool or should ever be written to one.

Three headings finish the sample: "6. Proposed Agenda", "7. Talking Points & Anticipated Questions" and "8. Action Items Draft".

The agenda is a numbered list for a 45-minute meeting, with a fixed number of minutes on each item:

1. How both clients are feeling, including Casey's work news and the new grandchild (10 min)
2. The quarter, the equity drift, and whether to rebalance (15 min)
3. The Roth conversion opportunity (10 min)
4. Open items: the umbrella policy and the 529 (5 min)
5. Next steps (5 min)

Equity drift here means that equities stand at 65% of the portfolio against a 60% target.

The action items draft is a checklist with every box still empty, and its entries come from topics raised earlier in the document:

```markdown
- [ ] Rebalance decision — confirm in meeting
- [ ] Model partial Roth conversion; send summary
- [ ] Deliver 529 comparison
- [ ] Close umbrella policy review with quote decision
```

Each line matches an agenda topic. The rebalance entry records no outcome, leaving that decision to be confirmed when the advisor and clients meet.